InvokeModel is the Amazon Bedrock (`bedrock-runtime`) API through which Claude's beta feature Resumable Messages works, streaming or not. The Converse API does not support it, and AWS GovCloud is excluded. Two more limits hold on both `bedrock-runtime` and `bedrock-mantle`. A request in a batch inference job neither gets a resumption token, the value that continues a stopped turn, nor can send one. Message threads are unavailable, whether or not Resumable Messages is enabled.